All of Viktor's end-to-end tests pass after he moved a spending cap from an expense bot's prompt into the code that files reimbursements. His manager asks whether that proves the cap works.

According to Anthropic's single-agent-loop-kit, it does not. The kit's fold step, which turns a subagent into a skill and tools in the main agent, explains that the eval cannot show a moved rule is enforced: a task that passes because the model never tried the forbidden action says nothing about what the tool would have done.

The kit's method is a direct call. When a rule moves from a prompt into a tool, the developer calls the tool personally with a case that breaks the rule and checks that it refuses, then makes that a unit test. Viktor submits an over-cap reimbursement straight to the tool, confirms the refusal, and commits the check as a test.